**Q: Isn't there a single "web tools" config in the Java SDK for Claude Managed Agents? I expected one flag to cover both search and fetch.**

Each tool gets its own class. `web_fetch` is configured with `BetaManagedAgentsWebFetchToolConfigParams`, and `web_search` with `BetaManagedAgentsWebSearchToolConfigParams`. Both builders take `.enabled(...)`, and each built config is attached to the agent toolset through a separate `.addConfig(...)` call:

```java
BetaManagedAgentsAgentToolset20260401Params.builder()
    .addConfig(BetaManagedAgentsWebFetchToolConfigParams.builder().enabled(false).build())
    .addConfig(BetaManagedAgentsWebSearchToolConfigParams.builder().enabled(false).build())
    .build()
```

Turning both off thus takes two calls. Flip a value to `true` only when the agent's described job needs the web; a general-purpose or open-ended agent keeps both off. The two classes are imported from `com.anthropic.models.beta.agents`.